**Is there any guidance in Anthropic's GitHub repositories on replacing Zoom's gallery view with my own video layout?**

Yes. Anthropic's knowledge-work-plugins repository on GitHub has a partner-built folder that contains a Zoom plugin, a Claude plugin for planning, building and debugging Zoom integrations. That plugin includes a use-case guide titled "Immersive Experiences", stored at `skills/general/use-cases/immersive-experiences.md`. The guide covers building custom video layouts that replace the standard Zoom gallery view, and it does this with the Zoom Layers API. It lists layout patterns, describes a host-and-participant architecture, gives a JavaScript quick start and offers performance advice.